Release managers for the Model Context Protocol (MCP) prepare each formal review of SEPs (MCP proposals) 2 weeks before the Core Maintainer meeting. Together with the Core Maintainers, they select the proposals that are ready, then publish the agenda and the proposal links. They also invite each proposal's authors and its working group lead or sponsoring Core Maintainer. In the week before the meeting, reviewers leave comments on the SEP pull request, and authors and sponsors respond and identify the questions that need discussion.